**Q: Claude Code ran a `.ps1` script on my Windows machine even though I never touched the execution policy. Did it change my system settings?**

No. Claude Code spawns PowerShell with `-ExecutionPolicy Bypass` at process scope only. That lets `.ps1` scripts and module imports work on default Windows installs while the machine's policy stays unchanged.

The bypass has a limit: a process-scope setting doesn't override Group Policy `MachinePolicy` or `UserPolicy`, so enterprise policies still apply.

If you want Claude Code to respect the machine's effective execution policy instead of bypassing it, set:

```
CLAUDE_CODE_POWERSHELL_RESPECT_EXECUTION_POLICY=1
```